**Design note: distributing MCP servers from a Claude apps gateway policy**

*Mechanism.* A Claude apps gateway policy provides MCP servers through the `managedMcpServers` key, set in the policy's `cli` block in `gateway.yaml` (or its `code` block, where the policy uses that key). Every Claude Code client that the policy matches receives these remote servers, `http` and `sse` only, alongside the servers that developers add themselves. Both the gateway server and the clients need Claude Code v2.1.259 or later, and earlier clients ignore the key.

*Failure mode.* At boot the gateway tests each entry against the same rules that Claude Code applies on the client. One failing entry is enough for the gateway to refuse to start, and it names that entry.

*Secrets.* The gateway's secret expansion replaces a `${VAR}` reference with the value of that environment variable. For `managedMcpServers`, the gateway resolves the reference from its own environment at boot, before the entry checks run. The reference keeps the value out of the YAML file, but not away from developers: each matching client gets the literal value and is able to read it. The header guidance for provided servers applies to the expanded value.

*Pre-deployment check.* With Claude Code v2.1.334 or later, this command checks the config file and its policies in CI or before a deployment:

```bash
claude gateway --config gateway.yaml --check config
```

No database is needed. Each `${VAR}` that the file references has to be set, and each `${file:/path}` file has to be provided.